The recommended implementation order in the Canopy build plan, from Anthropic's archived repository anthropics/riv2025-long-horizon-coding-agent-demo, has 49 numbered steps. They are grouped as Phase 0 Monorepo Setup, Phase 1 Shared Contract, Phase 2a Infrastructure, Phase 2b Backend, Phase 3 Frontend, and Phase 4 Integration + Polish. Phase 2a can overlap with 2b. The plan warns the coding agent: "Follow these phases IN ORDER. Do NOT skip to frontend UI before Phase 1 and 2 are done."